**What happens to a badly formed end-customer ID (Python SDK)**

Send a value like `not-a-profile` as the end-customer ID and the Claude API refuses the call with status `400` and type `invalid_request_error`:

```python
client.messages.create(
    model="claude-opus-5-6",
    max_tokens=1024,
    messages=[{"role": "user", "content": "Hello, Claude"}],
    user_profile_id="not-a-profile",
)
```

Claude Platform on AWS does the same, along with Anthropic-managed Claude Models on Google Cloud and Microsoft Foundry deployments hosted on Anthropic. Malformed input is only one way to fail. The rejection comes from the user profile ID check that each of these platforms applies to every request.